A cyclist types "convert biking.mp4 to mov format" into a chat with Claude. Claude is connected to a Model Context Protocol (MCP) server whose `convert_video` tool turns an MP4 into a MOV and requires a path to a video file on the local machine. The cyclist knows that the clip is in `Movies/Sports`, but the tool receives only `biking.mp4`.

The cause is missing context. Claude has no way to search an entire file system for the place where a file lives, so it would call the tool with just the filename. MCP roots solve this problem. Roots grant an MCP server access to specific files and folders on the user's machine. With the Movies folder granted as a root, Claude can see which directories are accessible, look through them for `biking.mp4`, and pass the full path to `convert_video`.